A health journalist is writing about a drug study that finished some time ago. She wonders when such a study has to appear in public records and when its findings are due.

ClinicalTrials.gov, the NIH/NLM registry that Claude's ClinicalTrials.gov connector searches, comes with two timing rules. All interventional trials of FDA-regulated products must be registered before enrollment begins, per FDAAA 801. Results must be submitted within one year of study completion. The registration rule as stated covers interventional trials of FDA-regulated products.

She connects ClinicalTrials.gov under Settings > Connectors in Claude and asks for completed trials of the drug; the `search_trials` tool finds trials by intervention and by recruitment status such as COMPLETED. For a specific trial, `get_trial_details` takes its NCT identifier and returns protocol information, including links to published results.